Labelling a run "Code review session", attaching a repository to it and enabling async tools can all be done at the moment a Claude Managed Agents (beta) session starts. The label is the `title` string, attachments such as a `github_repository` go in the `resources` array, and the third setting is written `async_tools: { type: "enabled" }`. They sit next to `agent: { type: "agent", id: agent.id, version: agent.version }` and `environment_id`, which point at an existing agent and environment. The TypeScript method that takes all five fields is `client.beta.sessions.create`.